The live progress pane of the code-modernization plugin for Claude Code does not decide whether a module has been verified. It only displays the verdicts, and a script computes them. The pane accepts three exact values: `PROVEN`, `PARTLY PROVEN` and `NOT PROVEN`. If a verdict is anything other than one of those three exactly, the pane ignores it.